**Q: Address blocklists usually fall to a redirect or DNS rebinding. Isn't the MCP Inspector's OAuth check just as easy to bypass?**

Both tricks are handled in v2. The destination guard is the check that keeps server-named OAuth URLs away from link-local and cloud metadata addresses, and it examines every redirect hop again. When a hop goes to another origin, only content-negotiation headers are carried along. For DNS rebinding, the address the guard checks is the same address it connects to, so a hostname cannot resolve one way for the check and another way for the connection.

One setup changes this. With `HTTPS_PROXY` in use, the proxy resolves hostnames, so keeping metadata addresses out of reach becomes the proxy's responsibility.